Arjun keeps a checklist of scripts he runs by hand around his Claude Code work, and he often forgets one. He also wants his build dashboard called automatically, with only the dashboard's own token usable in that request.

The `hooks` setting runs your own commands, called hooks, at points in Claude Code's lifecycle, which replaces the checklist. For the dashboard he uses an HTTP hook, one that targets a URL. The setting `httpHookAllowedEnvVars` limits which environment variables HTTP hooks can put in headers, so he restricts it to the token's variable. Both keys can go in any settings file: user (`~/.claude/settings.json`), project (`.claude/settings.json`), local (`.claude/settings.local.json`), or managed. A related key, `allowedHttpHookUrls`, limits which URLs HTTP hooks can target.